After a merger, a systems administrator at a software consultancy finds several near-duplicate roles in the firm's Claude organization. He has to tell his manager which of them his team is allowed to edit or remove.

The answer is in the output of List RBAC Roles (`GET /v1/organizations/rbac_roles`). This beta Claude API endpoint lists role-based access control roles and works for Claude Enterprise organizations only. A role that the organization's administrators can change and delete is marked like this:

```json
"source": {
  "type": "custom"
}
```

He filters the `data` array for roles whose `source.type` equals `"custom"`, and those are his candidates. The filter should match `"custom"` exactly. Selecting everything other than `"built_in"` (roles that Anthropic provisions and administrators cannot change or delete) is unreliable, because more `type` values may be added.